**Do I have to answer the wait call?**

*With async tools in the Claude Messages API, Claude called the `wait` tool. I treated that as a signal to my app, skipped it, and sent my next message. Now I get "`tool_use` ids were found without `tool_result` blocks immediately after".*

A wait call needs a `tool_result` like any other call. This 400 error means that a call in one of Claude's responses has no result in the message directly after it, or that other content sits ahead of its result. The wait call in the last response is one possible culprit.

In the message right after Claude's response, answer every call from that response, the wait call included. Place those results first, before text or any other content.